**Agent SDK quickstart**

The Agent SDK quickstart is a guide that takes a developer to a first working agent with the Claude Agent SDK. It can be followed in either TypeScript or Python, and it includes the setup steps. The finished agent has a concrete job: it finds bugs in a sample file and fixes them. The quickstart is one of the starting points recommended for people who are new to the SDK.